Marguerite, a real estate agent, has a talking-head video about a new listing. She wants readable words on screen and has no opinion on their design. She asks what she gets if she picks nothing.

In the QuickDesign CLI, `quickdesign video subtitle` has five style presets, each a ready-made caption look: `default`, `tiktok`, `minimal`, `karaoke` and `reels-pop`. Omitting `--style` applies `default`:

```bash
quickdesign video subtitle ./final.mp4 -o ./final-subbed.mp4 --wait
```

The `default` preset is bold white Montserrat at size 65 with a yellow highlight and a 2 px black stroke. It sits at the bottom of the frame, shows 5 words per line and has animation on. The quickdesign skill in the anthropics/claude-plugins-community repository describes it as "Balanced, readable, works for most content" and calls it a good baseline for talking-head, narration and mixed content.